Every night at 3 a.m., a scheduled job has an agent reorganize a design studio's asset folders. Tired of stalls, the developer considers waving through anything the agent pauses on. Claude Managed Agents guidance says otherwise: never answer `allow` to every paused call, and answer `deny` when nobody is watching.

A paused call is an `agent.tool_use` or `agent.mcp_tool_use` event with `evaluated_permission == "ask"`. The Python client resolves it by sending a `user.tool_confirmation` event that points at the paused event's ID:

```python
client.beta.sessions.events.send(
    session_id=session.id,
    events=[{
        "type": "user.tool_confirmation",
        "tool_use_id": event.id,
        "result": "allow" if approve(event) else "deny",
    }],
)
```

`approve()` is the developer's own function, not part of the SDK. It can ask a person or apply a rule. For the studio's unattended nightly run it returns `False`, which sends `"deny"`.